**Where webhook callbacks go in a Zoom Rivet app**

For webhook callbacks, a Zoom Rivet application needs an endpoint that ends in a specific suffix, and this suffix is required rather than optional. The finding was recorded by the Rivet SDK skill, part of the partner-built Zoom plugin for Claude, after it validated its guidance against four Zoom Rivet repositories. The required ending for the callback endpoint is `/zoom/events`.